**Overview: Claude for Security Leaders, Level 2**

"Claude for Security Leaders, Level 2: From Findings to Fixes at Scale" is a virtual workshop that Anthropic offers free of charge. It lasts 90 minutes, is scheduled on multiple dates, and was built for security individual contributors as well as security leaders. Its tagline is "Run security with Claude, not just a scan."

The workshop continues from Level 1, where attendees took one flaw from scan to a draft fix. Level 2 widens the scope and hands Claude a bigger project with four parts. Attendees put a threat model to work, burn down a realistic scanner backlog, fix findings with tests and pull requests, and hunt down every other place the same flaw lives. A finding here is an issue that a scan reports, and the scanner backlog is the set of findings waiting to be handled.

All of this work takes place in a guided browser simulation of the Claude Security plugin, which is in beta. The code under examination belongs to a practice app, and attendees have nothing to install.

Anthropic describes the expected starting point in two parts. An attendee should have finished Cyber Level 1 or already use Claude for security work. The attendee should also have a backlog, a scanner or a release process that they want Claude to help with.